Three regulations, 45 CFR Part 46, 21 CFR Part 50 and 21 CFR Part 56, are cited as examples of the requirements an investigator must meet when obtaining and documenting informed consent. Adherence to ICH Good Clinical Practice (ICH GCP) is worded as a "should" alongside that "must." The wording appears in Section 10.1.1, Informed Consent Process, of FDA-Clinical-Protocol-Template.md, part of the clinical-trial-protocol skill in Anthropic's anthropics/healthcare repository.